**I'm exporting my Cowork work from Claude Desktop. My pending reminders are part of the export, correct?**

They aren't. A reminder, which you can ask Claude for when your organization deploys Claude Desktop with its own model provider, stays with its task on your computer. An export of your work leaves it out, and it also stays behind if your organization moves your work to its own server. Claude Desktop does tell you what was left: it names the reminders that you asked for, either in a notice after the move or on the last screen of an import or export. Use that list to ask Claude to set each reminder again.